A crash inside a background thread at a solar-panel monitoring company never reaches Claude: the job dies and the agent has nothing to report. In Anthropic's Python async tool loop example for the Claude Messages API, the loop reads the exception from the finished future, the handle of the background job, and turns it into a failed result:

```python
error = future.exception()
if error is not None:
    results.append(
        {
            "type": "tool_result",
            "tool_use_id": tool_use_id,
            "content": f"{package}: {type(error).__name__}: {error}",
            "status": "failed",
        }
    )
```

The content gives the package, the exception type and the message. The `package` value is available because the loop stored it with the running call when the work started, so the name appears in the result whether the call fails or gets stopped.